**I found what looks like a security hole in an MCP SDK. Should I open an issue, or just send a PR with the fix?**

Do neither. Security issues in the Model Context Protocol (MCP) project must not be reported in public issues, discussions or pull requests. Open a private advisory on the affected repository instead, at this address:

```
github.com/modelcontextprotocol/<repo>/security/advisories/new
```

Replace `<repo>` with the name of the repository that has the problem. If you can't tell which repository to file against, ask the MCP Security Interest Group in `#security-ig`, which takes questions that are not themselves a report.